**Q: Our team builds on the Claude API through the Claude Console. Can we use the Plugins API to set default installation for a plugin marketplace, or is that tied to a certain plan?**

It's tied to Claude Enterprise. The Plugins API, including the Update Plugin Marketplace endpoint (`POST /v1/organizations/plugin_marketplaces/{marketplace_id}`) that sets a marketplace's default installation setting, is available to Claude Enterprise organizations only. A Claude Platform (Claude Console) organization like yours can't use it. One more exclusion applies: organizations with HIPAA readiness enabled don't get the Plugins API either. To call the endpoint, you need a Claude Enterprise organization without HIPAA readiness enabled, plus an Admin API key with the `write:plugins` scope.